**`service_tier` in beta Message Batch requests**

`service_tier` is an optional field in a request's `params` on the Claude API beta endpoint `POST /v1/messages/batches`. It determines whether the request uses priority capacity (if available) or standard capacity. Anthropic offers different levels of service for API requests, and this field accepts two values, `"auto"` and `"standard_only"`.

```json
{"service_tier": "standard_only"}
```